**Q: A 90,000-token compaction trigger is far cheaper than the default on Claude Haiku 5.5. That's just because shorter prompts mean fewer tokens, isn't it?**

Only a small part of it. Most of the gain comes from avoiding Claude Haiku 5.5's long context prices, which apply to prompts over 100,000 tokens. In Anthropic's cached Messages API sessions, measured from the request after the first compaction through the last compaction, a request cost $0.00605 USD at the default 150,000-token trigger and $0.00181 USD at 90,000. Reprice every prompt at the rates for up to 100,000 tokens and the default falls to $0.00206 USD per request. On that basis, the 90,000 trigger saves just 12%. The rest comes from staying in the lower price tier.